**For tool calls in my `/claude-api build-eval` traces, I've been adding an `arguments` object next to the tool name. A coworker says that's the wrong shape. What's correct?**

Your coworker is right: the arguments belong in `content`, pretty-printed and stored as a string. Each tool call is its own turn in the trace's JSON list:

```json
{"role": "tool_call", "name": "get_quote",
 "content": "{\n  \"symbol\": \"AAPL\"\n}",
 "thinking": "Need the current price."}
```

`role` is `tool_call`, and `name` is the tool that was called. The escaped quotes and `\n` sequences appear in `content` because the formatted arguments are serialized into a string. `thinking` is optional and holds the extended-thinking text that preceded the call, so omit it when there was none.